**Moving cloud credentials from a Compose install to a cluster**

On Docker Compose, a self-hosted Claude Managed Agents server gets its cloud credential from variables and files that you pass to it one by one. That approach doesn't carry over to Kubernetes, where the chart forwards no Azure, AWS, or Google Cloud variables. A cluster install uses a service account annotated for the cloud's workload identity; look in the chart's `values.yaml` for the annotation. The account is attached through `server.serviceAccountName`, and on Azure Kubernetes Service you also set `server.azureWorkloadIdentity` to `true`.